Auto, the model router in Claude Enterprise, generally keeps a conversation on the model it picked. The reason is the prompt cache, which lets Claude reuse the earlier conversation instead of reprocessing it with every message. Because each model has its own cache, switching models mid-chat means reprocessing the full conversation at a higher cost. Anthropic gave this explanation when it introduced Auto in beta on December 14, 2026.